Imagine pausing a cost-cutting loop on a Claude-powered app and continuing it in a new session. If nothing on disk says that cost was the aim, the resumed eval hill-climb may start chasing a higher score, with no warning that it changed course. Writing down the metric to move, which way to move it and what to keep steady prevents that drift:

```json
"approve_each_round": false,
"goal": {"target": "cost_usd", "direction": "lower", "hold": ["accuracy"]}
```

That record belongs in `_state.json`, the hill-climb's state file, under the `goal` key.